**Avoiding repeated alerts from one organization event**

An on-call engineer who gets paged twice for a single `external_key.failed` event may be seeing a duplicate delivery. Organization webhooks, in beta on the Claude API, can deliver the same event to an endpoint more than once. To act only once, record an identifier for each event you handle and skip any you have seen. The identifier to use is the event's `id`, which you can also read from the `webhook-id` header because the two values match.